**Directories after a rewind**

A directory that an agent created during a session is still there after the files are rewound. Likewise, a moved directory doesn't move back, and a deleted directory isn't recreated. All three cases come from the file-content-only limitation of file checkpointing, the Claude Agent SDK feature for restoring files to a previous state in Python and TypeScript. Rewinding acts on files and doesn't reverse the creation, move, or deletion of directories.